The `await foreach` statement is what C# code pairs with `ResultsStreaming` to walk through a batch's results asynchronously in the Anthropic C# SDK. Each pass of the loop receives one item from the Claude Message Batches API. That item exposes two members: `CustomID`, the label of the request, and `Result`, the request's outcome.

```csharp
await foreach (var item in client.Messages.Batches.ResultsStreaming(batch.ID))
{
    var id = item.CustomID;
    var outcome = item.Result;
}
```